One host or a Kubernetes cluster? The answer selects the production deployment for an MCP tunnel, the research preview feature of Claude Platform that lets Claude reach a private MCP server. A team with a single machine gets a hardened setup, and may use programmatic access or go without it; that option is Deploy with Docker Compose. A team on Kubernetes has its credentials managed automatically by choosing Deploy with Helm.